After pushing a policy file to a batch of developer laptops, a desktop support technician wants proof that Claude Code actually read it, without waiting for someone to break a rule.

The `/status` command inside Claude Code gives that proof. On a computer that has the managed settings, the technician runs `claude`, signs in with a Claude Enterprise account, and enters `/status`. Two lines matter for the sample settings recommended to HIPAA-ready organizations:

- `Setting sources` lists `Enterprise managed settings`, followed by the source in parentheses, for example `(file)`.
- `Allowed providers` reads `Anthropic API (managed allowedProviders)`, which corresponds to `"allowedProviders": ["anthropic"]` in the deployed settings.

If `Setting sources` omits the enterprise entry, or the `Allowed providers` line is absent, the technician should next check whether the policy is in force on that computer.